**Q: We have lots of call recordings but no official brand documents. Does Brand Voice change its scoring for that case?**

It does. When Tribe AI's Brand Voice plugin for Claude Cowork builds guidelines primarily from conversational sources, with no AUTHORITATIVE documents available, three adjustments apply. Voice Attributes derived from 5+ transcripts are rated Medium rather than Low. A Messaging Framework built from consistent patterns across 5+ calls is also Medium. In the overall confidence calculation, the Language Patterns weight rises from 10% to 20%, with that 10% subtracted from Voice Attributes. The guideline metadata then carries this note: "Guidelines generated primarily from conversational sources — team review recommended to formalize."